Requests that continue to fail with an HTTP error after you rotated the client certificate and key call for a restart of Claude Code, which loads the new pair. A connection reset or a rejected TLS handshake from the gateway is handled differently: those failures cause Claude Code to read both files again on its own. This is how Claude Code responds to gateway rejections during mTLS (mutual TLS) rotation.